Planning a delivery schedule with conflicting constraints is the kind of task where a developer may want Claude to reason before committing to a reply, and may or may not want to see that reasoning. Claude Platform covers both wishes with one feature, called thinking. Claude reasons through the problem ahead of its answer, and the amount of reasoning that is visible is left to the developer. The reasoning is carried in `thinking` content blocks of a Claude API response, on supported models such as Claude Opus 5.5.